**A plugin's `bin/` directory in Claude Code**

The `bin/` directory of an enabled Claude Code plugin is added to the `PATH` of the Bash tool's shell. As a result, Claude's Bash commands can run any executable stored there. The PowerShell tool behaves differently: a command Claude runs with it has these directories on its `PATH` when it runs outside the sandbox, and doesn't have them when it runs inside the sandbox. Read every file in `bin/` when you review a plugin.